# Plugin failures that come from the user's setup in Claude Code

Not every plugin error in Claude Code is a bug in the plugin. Hooks and bundled MCP servers can depend on things that the user supplies: programs on the `PATH`, environment variables and option values. Three messages belong to this group.

The first comes from a hook. When a hook fails, the transcript shows its stderr beneath a `<hook name> hook failed` notice or following `hook error: Failed with non-blocking status code:`, and that text is where diagnosis starts. If it reads `/bin/sh: node: command not found`, Node.js is either not installed or not reachable. The `PATH` that counts is the one in the terminal where `claude` is started, so the user installs Node.js or adds it there. For stderr with no known fix, debug logging captures the full output.

The second appears in the **Errors** tab of `/plugin`, as `Invalid MCP server config for "<server>": <error>` with the error `Missing environment variables: <names>`. The launching shell matters again. The user sets the named variables in the shell that starts Claude Code and then opens a new session.

The third has the same `Invalid MCP server config` prefix but a different remedy. `URL is unset or invalid` means that the server's URL refers to a `${user_config.*}` option, one of the plugin's user-supplied settings, and that option has not been set. The fix happens at the Claude Code prompt rather than in the shell:

```text
/plugin configure <plugin>
```